A chat interface that shows a short lead-in sentence before each tool call will have nothing to display when Claude Opus 5 is made to call a tool. The response begins with the `tool_use` block, even if the prompt says "tell me what you're about to do first." This is how forced tool use behaves in the Claude API, on models that accept `tool_choice` type `any` or `tool`. Anthropic's testing suggests that performance isn't reduced by it. The `auto` type, which works on every model, lets Claude think or explain before a call but doesn't guarantee the call.